When a company adds a product line, comes under a new regulator, enters a new geography or takes on a new third-party dependency, its launch triage cannot route on that change until the risk calibration includes it. An out-of-date calibration produces out-of-date triage. Anthropic lists this among the pre-deployment warnings for Launch Radar, its Claude Managed Agent template in anthropics/claude-for-legal, whose risk classification depends on the calibration kept in the plugin configuration.